**What is the Copy Any Design plugin I saw in the Claude marketplace?**

Copy Any Design is a plugin made by WeInc and listed in the Claude marketplace. You point it at a website whose look you like, and it produces a live website of your own in that same design, carrying your name and your words. WeInc's listing describes it this way: "Copy Any Design turns a website you like into your own." The result is a separate site built for your business, so the design comes from the page you admired while the name and text on it are yours. Using the plugin requires a WeInc account.